**Q: Fail open versus fail closed in Claude's Inference hooks: where's the setting, and do uploads follow the same rule as prompts?**

Set **Mode** under **Failure handling** on the Claude Enterprise Inference hooks page. **Block the request** fails closed: when your AI security server can't deliver a verdict, inference stops, and a file is refused. **Allow the request** fails open: the request reaches the model uninspected, and a file proceeds.

Files have two exceptions. In some failures a file can be refused under either setting, even with file checks (a beta feature) turned off. And if Anthropic can't read whether your organization may use Inference hooks, a file proceeds unchecked under **Block the request**, and your size limit doesn't apply to it.